**Getting minor review findings back in Claude Code**

A developer who saw fewer small remarks in Claude Code reviews after December 15, 2026 was seeing an intended change in version 2.1.348. On Opus 5.5 and Fable, at effort levels under max, terminal and cloud reviews hid minor findings and searched for bugs that had been missed. The command affected was `/code-review`, and adding `--include-pre-existing` or `--include-nits` brought the findings into view:

```
/code-review --include-pre-existing
```